**The ticket-deflector gotchas file**

`small-business/skills/ticket-deflector/reference/gotchas.md` is a reference file in the GitHub repository anthropics/knowledge-work-plugins. It belongs to ticket-deflector, a skill in Anthropic's small-business plugin that drafts customer replies for a business owner, and it describes the edge cases where that skill is most likely to go wrong. There are three: matching the owner's voice instead of a generic "professional" tone, flagging data gaps inline instead of at the end, and handling multiple PayPal transactions for the same customer. Each entry explains why it matters and pairs a bad example with a good one.